**Q: A new term is starting and we have a fresh group of students. What does the legal-clinic plugin do with last semester's cases when we roll over?**

According to the customize skill in Anthropic's legal-clinic plugin, a new semester rollover does three things. It archives the prior semester's active cases, carries forward the matters that you flag as continuing, and prompts the incoming students through the plugin's `/ramp` command.

Carrying a matter forward depends on you, so flag the ones that are continuing. The rollover is handled through `/legal-clinic:customize`, and "new semester" is one of the requests that the skill is meant for. The Semester section of the clinic profile holds the rollover rules and active students.